**Q: In the Canopy spec, I figured assignee swimlanes were purely a visual grouping, so moving a card between them wouldn't change the issue. Correct?**

No, the move changes the assignee. The Kanban scenario in prompts/canopy/BUILD_PLAN.md (from the archived anthropics/riv2025-long-horizon-coding-agent-demo repository) enables swimlanes by Assignee, which groups Canopy's board issues by the user they are assigned to. Dragging an issue into a different swimlane then assigns it to that lane's user. Afterward the tester disables swimlanes and verifies the flat view.

Just before that, the same scenario tests WIP (work-in-progress) limits. It sets a limit of 2 on the In Progress column, adds a third issue there, and verifies that a WIP limit warning appears.